**What happens to the cached Zoom token when I stop the server in the Zoom plugin's S2S OAuth with Redis example?**

It gets deleted, provided the process receives `SIGTERM` or `SIGINT`. The Server-to-Server OAuth with Redis example in the Zoom plugin, a partner-built Claude plugin in Anthropic's knowledge-work-plugins repository, registers one `cleanup` function for both signals:

```javascript
const cleanup = async () => {
  console.log('Shutting down gracefully...');
  await redis.del('access_token'); // Clear cached token
  server.close(() => {
    redis.quit(() => process.exit());
  });
};

process.on('SIGTERM', cleanup);
process.on('SIGINT', cleanup);
```

The order is fixed: the function removes the `access_token` key from Redis, closes the server, quits Redis, and finally exits the process.